**Automating a dependency check on GitHub**

Checking for outdated dependencies and opening an issue about them is a job that can run from a written instruction. The following step gives that instruction as a `prompt`, next to the API key:

```yaml
- uses: anthropics/claude-code-action@v1
  with:
    anthropic_api_key: ${{ secrets.ANTHROPIC_API_KEY }}
    prompt: |
      Check for outdated dependencies and create an issue if any are found.
```

Scheduled tasks, automated PR reviews and general workflow automation are the jobs this pattern is meant for. It is the example that Claude Code Action's Experimental Features page gives for Automation Mode, the automation-oriented mode also known as agent mode.